Users who look for how to get `/commit`, `/commit-push-pr` and `/clean_gone` will find a two-sentence answer under the README's Installation heading: "This plugin is included in the Claude Code repository. The commands are automatically available when using Claude Code." The plugin in question is Anthropic's Commit Commands Plugin, which supplies those three git workflow commands.